Tomasz maintains a library that implements the Model Context Protocol (MCP), and something in the project's activity puzzles him. The March specification has not shipped yet, but maintainers are already discussing priorities for September. He wonders whether the March release was abandoned or whether releases now come faster.

Neither has happened. Every MCP specification release has an eight-month cycle, while releases are published six months apart. The two numbers fit together because planning for the next release starts 2 months before the current release is published. Consecutive cycles therefore overlap by two months.

What Tomasz is seeing is that overlap: the current release is approaching publication while planning for the following one has already begun. If he wants to follow a release from its very first step, he starts paying attention two months before the preceding version comes out.